While configuring a workspace for a contract-analysis tool, a law firm's developer considers attaching the firm's own encryption key as a trial, planning to detach it if something stops working.

No such trial exists in Enterprise Frontier Safeguards (EFS), the beta feature she is setting up on Claude Platform on AWS. Attaching a customer-managed key is permanent. It also has two side effects. It can permanently turn on Access Transparency, which records Anthropic personnel access to the data it covers, and it turns off some features.

The key is also the only optional step in EFS setup, so she can complete the setup without attaching one. If the firm does want the key, it should first find out which features the key disables and whether the contract tool relies on any of them. An Organization Admin then attaches it in the Claude Console.